How many installs has a published Claude plugin had, which of its skills and MCP servers run most often, and at what rate do errors occur? A publisher whose plugin is listed in Anthropic's directory at claude.ai/directory can check each of these, along with figures on versions. Run frequency is given for every skill (workflow instructions for Claude) and every MCP server (the link to a product or data). All of it is found in the developer portal.